`/legal-clinic:client-intake`, a skill in Anthropic's legal-clinic plugin for law school clinics, has a fallback for when the supervisor has not provided a guide for the practice area. It tells Claude to run the generic intake and to close the intake summary with this note: "This was a generic intake — your supervisor can tailor the questions for your clinic type with `/legal-clinic:build-guide`."